No beta header and no tie to the computer use system prompt: those two properties defined a pair of Claude API tool versions released on February 24, 2025. Their functionality matched the versions that came before, so the update was about independence from computer use and not about new commands. The bash tool version was `bash_20250124`, and the text editor tool version was `text_editor_20250124`.